A team lead at a fintech startup asked each developer to paste the same list of permitted and blocked MCP servers into their own Claude Code settings. It works until people edit it. The two keys involved are `allowedMcpServers`, the allowlist of permitted servers, and `deniedMcpServers`, the denylist of blocked ones:

```json
{
  "allowedMcpServers": [{ "serverUrl": "https://*.example.com/*" }],
  "deniedMcpServers": [{ "serverUrl": "https://staging.example.com/*" }]
}
```

Both can live in any settings scope. For enforcement, though, they should be delivered through a managed settings source: server-managed settings, `managed-settings.json`, an MDM profile, or the registry.

Allowlist entries from every scope still combine, so users can broaden a managed allowlist unless `allowManagedMcpServersOnly` is also `true` in managed settings.